At a school district, a systems administrator wants one app that can remove mistaken posts and correct outdated announcements in Zoom Team Chat, whichever staff member wrote them. He also hopes it can clear out people's queued messages.

For the first part he requests `chat_message:write:admin`, the classic OAuth scope described as "View and manage all users' team chat messages" in the Zoom plugin's scope reference (anthropics/knowledge-work-plugins). Its listed APIs send, update, delete, react to and get messages, get a forwarded message, mark a message read or unread, send and upload chat files, and list a user's chat messages. The second hope is not covered by that list. The reminder, bookmark and scheduled-message APIs, including Delete a scheduled message, appear under the current-user scope `chat_message:write` and not under `chat_message:write:admin`.